Ingrid writes typed backend code for a travel booking service. Her data class for the reply to a Google Cloud key and bucket settings change declares the project number as an integer and the dates as Unix seconds, and parsing fails on the first real reply.

The reply comes from the Claude API's beta Update Google-Managed Project Data Controls endpoint, which manages a project's settings for Claude on Google Cloud's Agent Platform. All of those values arrive as strings:

```json
{
  "project_number": "123456789012",
  "updated_at": "2019-12-27T18:11:19.117Z"
}
```

That excerpt shows `project_number` in quotes even though it contains only digits. `updated_at` is a timestamp string in the form `"2019-12-27T18:11:19.117Z"`, and so is `expires_at`, which appears in each entry of `cmek.retired_keys` and `storage.retired_buckets`. Ingrid changes `project_number` to a string type and parses `updated_at` and `expires_at` from text into her language's date type.